**Remote Control and the names of untitled sessions**

Remote Control affects how Claude Code lists a session that has no title. In Claude Code v2.1.349 or later, with Remote Control turned on, an untitled session is listed under the name that claude.ai and the Claude app show for it, such as `mac-quiet-otter`. Both conditions apply: the version must be v2.1.349 or newer, and Remote Control must be on.